**The `limit` parameter of List User Profiles**

`limit` is an optional query parameter on the Claude API's List User Profiles endpoint, `GET /v1/user_profiles`. It caps how many user profiles one response can contain. Accepted values run from 1 to 100, and a request that omits `limit` uses 20. The value is a maximum, so it sets an upper bound on the page size.

```bash
curl "https://api.anthropic.com/v1/user_profiles?limit=50" \
    -H 'anthropic-version: 2026-10-21' \
    -H "Authorization: Bearer $ANTHROPIC_API_KEY"
```